**The customer reaction that stood out in Claude-powered legacy modernization**

Customers realizing that a legacy modernization "is now possible" was the most memorable reaction to one company's Claude-powered migration work, according to the person who heads the organization delivering it. The work in question moves decades-old enterprise systems onto modern stacks with Claude Code. The observation appears in an Anthropic customer case study and comes from Hyosup Bae, whose title at LG CNS is Director and Head of Build Center.